Priya trains small models on a cloud VM where her code and data already live. Her current routine is awkward: she copies files down to her laptop, works on them with Claude, copies them back, and keeps the lid open all evening whenever a long job is underway.

An SSH session in Claude Desktop removes both chores. In this kind of session, Claude Code runs on a remote machine, such as a dev box or a cloud VM, while Priya works in Claude Desktop on her own computer. Claude Code works with the code on the VM itself, and she can leave a task running there after she closes her laptop. To begin, she adds an SSH connection in Desktop's **Code** tab, chooses a folder on the VM, and sends her task. She should connect only to machines that she trusts.